**`COMPOSE_FILE` and `COMPOSE_PROJECT_NAME` in a self-hosted Claude Managed Agents upgrade**

`COMPOSE_FILE` lists the Compose files of a self-hosted Claude Managed Agents stack on Docker Compose. If the stack uses extra files, set the variable in the upgrade terminal and include every file, counting `docker-compose.yml` and any `docker-compose.override.yml`:

```bash
export COMPOSE_FILE=docker-compose.yml:docker-compose.egress.yml
```

`COMPOSE_PROJECT_NAME` carries the project name. Export it in the same terminal if your stack has a custom one.